**Q: We made a Compliance Access Key in spring 2026 purely for reading effective organization settings. It worked then, we haven't touched it, and now it gets 403. What changed?**

Most likely the key carries only `read:compliance_org_settings`. Before June 30, 2026, the Compliance API's effective organization settings endpoint required that separate scope. The scope has since been retired: it cannot be selected or granted when a key is created, and a key whose only scope is the retired one receives 403 Forbidden.

The fix is to create a new Compliance Access Key with `read:compliance_org_data`, the scope the endpoint requires now, and switch your job to it. The old key still appears in the `api_keys` array of the settings response for audit and cleanup visibility, although its scope grants no access.